**Q: What does the actual tool call look like when the PDF Viewer plugin drops a signature onto a page?**

The `/pdf-viewer:sign` command, in Anthropic's anthropics/knowledge-work-plugins repository, has Claude call the `interact` tool with the `add_annotations` action and an annotation whose type is `image`. Its example is:

```json
{"action": "add_annotations", "annotations": [
  {"id": "sig1", "type": "image", "page": 3,
   "imageUrl": "/path/to/signature.png",
   "x": 400, "y": 700, "width": 150}
]}
```

Here the annotation `sig1` puts the image file `/path/to/signature.png` on page 3 at `x` 400 and `y` 700 with a width of 150. Width and height are optional: if they are omitted, they are auto-detected from the image.